`bedrock-mantle` and `bedrock-runtime` are two separate Amazon Bedrock endpoints, and each carries different APIs for calling Claude. The `bedrock-mantle` endpoint hosts the Messages API at `/anthropic/v1/messages`, and the offering there is named Claude in Amazon Bedrock. The `bedrock-runtime` endpoint hosts the `InvokeModel` and `Converse` APIs, and that offering is named Claude on Amazon Bedrock. The two product names differ only in the words "in" and "on".